**Choosing a resolution for each participant in a Zoom layout**

Only the active speaker in Speaker View is recommended for HD, at 720p or 1080p. The remaining participants in that view should use 180p, which is also the suggested level for all videos in a 5×5 gallery and for small thumbnails. A 3×3 gallery sits in between, with 360p for all participants. These quality-by-view recommendations for Zoom Web SDKs come from the HD Video Resolution guide of the partner-built Zoom plugin in Anthropic's knowledge-work-plugins repository.